**Data retention: a Claude Opus 5.6 condition that Claude Opus 5.5 lacks**

Data retention for 30 days is a precondition for Claude Opus 5.6, waived only for organizations eligible to use the model with zero data retention (ZDR). Claude Opus 5.5 imposes nothing comparable. A request that falls short gets a 400 error from the Claude API. On Claude Models on Google Cloud (Google managed), it gets a 403 error until data sharing is turned on. Users of Legacy ZDR or of a cloud platform should find out whether they need to enable retention before they switch.